**Q: We do everything inside our cloud provider. Assuming we get verified, are we forced onto Anthropic's own API to use Claude Mythos 5?**

You aren't limited to the Claude API. Claude Mythos 5 is offered on five platforms:

- Claude API
- Amazon Bedrock
- Microsoft Foundry
- Claude Models on Google Cloud (Google managed)
- Claude Models on Google Cloud (Anthropic managed)

Google Cloud appears twice because it has two separate offerings, one managed by Google and one managed by Anthropic, and Mythos 5 is on both. The verification requirement remains the starting condition: the model is available only to organizations verified through Anthropic's verification programs, such as the Cyber Verification Program. Check the model ID for your platform too, since Amazon Bedrock uses `anthropic.claude-mythos-5` and the other four use `claude-mythos-5`.